A scheduled task in Claude Cowork runs work on a recurring timetable. Create one by asking Claude or by opening Scheduled in the sidebar. This example runs `/cost-anomalies`, a custom skill for cloud cost analysis:

```
Set up a scheduled task for every Monday at 7am: if a new month's billing export is in Infra/cloud-cost, run /cost-anomalies against it, write the anomaly report to that month's folder, and put the one-line summary for the infra channel at the top.
```

If the folder is on your computer, keep the computer on and awake with the Claude desktop app open.